**I'm new to this. After my script makes a workspace, how does my colleague get into it?**

*She's already in our Anthropic organization. I'm writing Python and I'm not sure which ID goes where.*

It takes two Admin API calls, and the second uses the result of the first. Creating the workspace returns an object whose `id` you pass when adding the member:

```python
ws = client.beta.organization.workspaces.create(name="Production")
client.beta.organization.workspaces.members.add(
    ws.id, user_id="user_...", workspace_role="workspace_developer"
)
```

The workspace ID is the first, positional argument. Your colleague's ID goes in `user_id`. Note the parameter name for her role: it is `workspace_role`, and this example sets it to `workspace_developer`. These methods exist in Anthropic SDK releases from August 26, 2026 on.